A contractor who works for several clients keeps opening Claude Code on a hospital laptop while signed in to another company's claude.ai workspace. The hospital's security engineer wants that sign-in to stop at launch.

The managed setting `forceLoginOrgUUID` fits. Set to the organization's ID, it makes Claude Code exit at startup when the claude.ai sign-in belongs to another organization. An Owner can copy the ID from claude.ai admin settings at claude.ai/admin-settings/organization.

```json
{
  "forceLoginOrgUUID": "xxxxxxxx-xxxx-xxxx-xxxx-xxxxxxxxxxxx"
}
```

This is one of four keys recommended for Claude Enterprise organizations preparing for the HIPAA configuration. The engineer should compare the value with the real organization ID before pushing it to any computer. A value that doesn't match makes Claude Code exit at startup for every developer who signs in with a claude.ai account, including the hospital's own staff.